# Matching exactly one plugin subagent

To make a Claude Code hook fire for one plugin-provided subagent and nothing else, write the matcher as `^my-plugin:reviewer$`. Two details explain that form. First, an agent that ships in a plugin is identified with its plugin scope, so its type is `my-plugin:reviewer` and not the plain frontmatter name. Second, the colon sends the matcher down the regular-expression path, where anchors at both ends give an exact match. This applies to the `SubagentStart` and `SubagentStop` events alike.